Updating an endpoint that your key never encrypted will usually still fail while Anthropic can't use that key, and so will creating an endpoint or replacing any signing secret. Listing breaks completely as long as a single endpoint has a value encrypted with the key. These failures usually come back as `500` errors. They are the organization-wide effects of an unusable customer-managed encryption key on the default workspace, in organization webhooks (beta) on the Claude API.